You wanted a checked result, but `claude-opus-5-6` replied in plain text without running anything. This can happen on borderline requests, because Claude decides whether code would help. Rewording is the remedy: explicit instructions to "run," "compute," or "execute" lead Claude to run code, and a borderline prompt can include a phrase like "run code to verify this." The wording steers Claude toward the code execution tool included in the Claude API request.